Prompt caching, which lets Claude requests resume from a cached prompt prefix, has stable status on these platforms: the Claude API, Amazon Bedrock, Amazon Bedrock (bedrock-runtime), Claude Platform on AWS, Claude Models on Google Cloud (Anthropic managed), Claude Models on Google Cloud (Google managed), and Microsoft Foundry.